A multi-tenant server for self-hosted Claude Managed Agents won't get automated reviews of its agent sessions for risky acts. Neither will a server that uses your own authorization service or one configured to turn away calls with no workspace. In all three cases, the feature called risk detection is unavailable. A gateway setup is harder to spot, because the **Risk detection** page shows up as usual. When `inference.provider` is `gateway`, though, no check succeeds: every one fails as soon as it starts.